`certificates.setupTokenSecret` stays in a Claude Enterprise MCP tunnel install's values even after the setup token's Secret is gone, because later upgrades and syncs work without that Secret. This command removes the Secret:

```bash
kubectl -n mcp-tunnel delete secret tunnel-setup
```

Running it doesn't revoke the setup token. An Owner still has to do that on the tunnel's page in claude.ai.